# Rollout plan: Claude API OpenTelemetry export in five gates

Each gate must pass before the next begins. A *destination* is the configuration that directs Claude API spans to our observability endpoint.

**Gate 1: models.** Every model we call appears among those supported.
- Version 5: `claude-opus-5`, `claude-opus-5-5`, `claude-opus-5-6`, `claude-sonnet-5`, `claude-sonnet-5-5`, `claude-sonnet-5-6`, `claude-haiku-5-5`, `claude-fable-5`, `claude-fable-5-1`, `claude-fable-5-2`, `claude-mythos-5`, `claude-mythos-5-1`, `claude-mythos-5-2`
- Version 4: `claude-opus-4-5-20251101`, `claude-opus-4-6`, `claude-opus-4-7`, `claude-opus-4-8`, `claude-sonnet-4-6`, `claude-haiku-4-5-20251001`
- Preview: `claude-mythos-preview`

**Gate 2: data handling is understood.** Export is eligible for zero data retention (ZDR), with restrictions on Covered Models, and a span's eligibility matches that of the feature behind it. HIPAA organizations can export metadata. SDK spans go from our environment straight to our exporter. Whatever is delivered is held outside Anthropic, subject to the receiving service's retention and access controls.

**Gate 3: an owner has the right role.** Adding or changing a destination takes the admin role in the Claude Console organization, while the developer role is enough for viewing. On Claude Models on Google Cloud (Anthropic managed), the owner needs `roles/claude.admin`, which also opens the Console. `roles/claude.user` permits viewing with the API.

**Gate 4: the Collector is reachable.** An OpenTelemetry Collector's OTLP/HTTP receiver defaults to port 4318, whereas the Claude API delivers over HTTPS on port 443. We either move the receiver to HTTPS on 443 or add a load balancer or reverse proxy in front.

**Gate 5: the test passes.** The owner clicks **Send test** on the saved destination's page. The Console replies that the test span was received or describes the delivery failure. Sign-off requires finding `anthropic.test` in the observability platform.